`ResultMessage.terminal_reason` reports why the query loop ended. The Claude Agent SDK for Python added the field in version 0.2.126, mirroring `SDKResultMessage.terminal_reason` in the TypeScript SDK. Its values included `"completed"`, `"max_turns"`, `"aborted_streaming"` and `"aborted_tools"`, among others. The two aborted values mean that the turn was cancelled through `ClaudeSDKClient.interrupt()`.

```python
def was_interrupted(result: ResultMessage) -> bool:
    return result.terminal_reason in ("aborted_streaming", "aborted_tools")
```